A live custom CMMS connector (the link to a plant's maintenance system, with Limble as the worked example) feeds six skills in the Claude for Manufacturing plugin. Without it, `breakdown-diagnosis` loses live asset records, open tickets and the current PM plan, and reads history from the export. `daily-production-report` loses its "maintenance work orders in progress" line, which is replaced from the maintenance export where one exists and otherwise omitted, with the omission stated. `breakdown-to-next-report`, `morning-plant-pulse`, `data-consolidate` and `root-cause-capa` read maintenance from the export and name it export-sourced in the freshness banner.